**Q: We've got a privileged email to outside counsel with a sales spreadsheet attached. The privilege-log-review skill will treat the whole thing as privileged because of the email, won't it?**

No. The privilege-log-review skill in Anthropic's claude-for-legal litigation-legal plugin tells Claude to analyze attachments separately from the documents they came with. Its own example matches yours: the email might be privileged, while an attached spreadsheet of sales numbers that is independently non-privileged is not. Each attachment keeps its designation unless it is confidently not privileged (❌), and attachments whose privilege turns on a subjective call are flagged for the attorney. Even a ❌ on the spreadsheet is a recommendation, since the designation stays on the log until the attorney removes it.